`BetaContentBlockParam.ofImage(...)` wraps a `BetaImageBlockParam` as a content block for the beta messages endpoint in the Claude Java SDK. The method that receives such blocks has a name that invites a mistake. On the beta `MessageCreateParams` builder it is `.addUserMessageOfContentBlockParams(...)`, with no "Beta" in it, and not `addUserMessageOfBetaContentBlockParams`.

```java
.addUserMessageOfContentBlockParams(List.of(
    BetaContentBlockParam.ofImage(image)))
```

In this fragment `image` is the result of a `BetaImageBlockParam.builder()...build()` chain. The list items are beta types even though the method name is unprefixed.